**Q: I'm coordinating our Enterprise Frontier Safeguards rollout on Claude Platform on AWS. Who do I need to pull in?**

Three roles take part in Enterprise Frontier Safeguards (EFS), which is in beta:

* **A cloud admin** runs a setup file obtained from the Claude Console. The file creates the Amazon S3 bucket and a key, and it grants Anthropic access.
* **An Organization Admin** works in the Claude Console to connect the bucket, turn on EFS for each workspace, and attach a key if you use one.
* **Your reviewers** review Safety Cases after setup.

The reviewers are needed because customer-owned storage requires Anthropic Human Review to be off, which leaves Safety Case review to people at your organization.